**Following one environment through the compliance feed**

To reconstruct the history of an environment from creation to deletion, list activities with `GET /v1/compliance/activities` in the Claude Compliance API and group the results by the environment's tagged ID. That ID is in `environment_id` on every one of these lifecycle records. Creation is logged as `environment_created`, a change as `environment_updated`, archiving as `environment_archived`, and removal as `environment_deleted`.